Noor tutors three students in Spanish and uses Claude on a Pro plan, on her laptop at home and on her phone between lessons. She has been hunting for a switch to flip so that Claude can carry context from earlier chats forward. She doesn't need to turn anything on: Claude's memory is on by default for Free, Pro, Max, and Ultra plans, on the web, in Claude Desktop, and in Claude Mobile.

Her brother works at a design agency on a Team plan and can't find the feature at all. The rule is different for him. On Team and Enterprise plans, owners control whether memory is available, so the person to ask is an owner of his organization.